A tool executed by the application calling Claude usually shows up at an Inference hooks AI security server (Claude Enterprise only) under the catch-all label `"client"`, which covers whatever the other labels don't. Execution by Anthropic splits in two. If Anthropic runs the tool as part of the requesting application, the label is `"application"`; if the Claude API runs it while serving the request, the label is `"platform"`. All three are values of `type` inside the `tool_info` object on each `tool_use` block of a tool call frame.